**Controlling which parts of a Claude request get cached**

Different parts of an application's requests to Claude change at different rates: tool definitions and system prompts usually stay consistent, while messages vary. Prompt caching lets a developer account for that by marking more than one point in the request, for example the last tool and the system prompt. There is a ceiling on such marks, and it is four, counted across the whole request. Each mark is a cache breakpoint, written as `"cache_control": {"type": "ephemeral"}` on the chosen block.